**Worked example: moving a Claude integration to Microsoft Foundry**

A developer has an assistant that runs against the Claude API and is asked to deploy a copy on Microsoft Foundry. The existing requests send the `server-side-fallback-2026-07-01` beta and include this field:

```json
"fallbacks": "default"
```

That field turns on server-side fallback, a beta feature. When a safety classifier refuses a request, the Claude API tries it again on a different model and returns one response, so the application makes a single call.

**Step 1: the first request on Foundry.** The developer sends the same body and receives a 400 `invalid_request_error`:

```text
The `fallbacks` parameter is not supported for Azure AI Foundry requests.
```

**Step 2: reading the name.** The developer wonders whether the request went to the wrong service, since the deployment is on Microsoft Foundry. It did not. "Azure AI Foundry" is another name that this message uses for Microsoft Foundry.

**Step 3: finding the cause.** The value of the field is not at fault. Swapping `"default"` for a list of entries would not help, because server-side fallback is unavailable on Microsoft Foundry altogether. The feature is offered in beta on the Claude API and on Claude Models on Google Cloud (Anthropic managed).

**Step 4: the change.** The Foundry build stops sending `fallbacks`. Refusals still need handling there, and two options exist: client-side fallback, or a retry that the developer writes. Either way the second attempt now comes from the application's side and not from the server. The Claude API build keeps its `fallbacks` field unchanged.